Routes, traffic and rendered maps from TomTom reach Claude through six tools. Map and visualization work falls to `tomtom-dynamic-map` and `tomtom-data-viz`. On the routing and traffic side, the names are `tomtom-traffic`, `tomtom-routing`, `tomtom-ev-routing` and `tomtom-reachable-range`. Each of them is part of the TomTom Maps MCP Server, a Claude marketplace listing.